A developer's code-migration agent renames functions across hundreds of files. Old file contents must leave the conversation or it will overflow the context window, yet later steps depend on knowing which files are already done.

On Claude Platform, two features work together here. Context editing, in beta behind the header `context-management-2025-06-27`, has a tool result clearing strategy (`clear_tool_uses_20250919`) that drops the oldest tool interactions once the prompt passes a trigger. The memory tool gives Claude files it can write to and read back. Combined, Claude can record the details it needs from a tool result in a memory file, then look them up once that result is gone. For the migration agent, this could be a running summary of finished changes. The pairing suits any workflow too long for the context window that still relies on earlier tool output.